Two administrators at a university department each change, one shortly after the other, which GitHub repositories Claude can write to. The next morning the first one finds her edit gone and asks why.

Both used Update Bundle Repositories, a beta organization endpoint of the Claude API for Claude Tag, on the same Bundle (the thing that grants Claude write access or read-only access to repositories):

```
POST /v1/organizations/claude_tag/bundles/{bundle_id}/repositories
```

The later of two updates wins. The endpoint replaces the repositories a Bundle grants, so her colleague's later write-access list took the place of hers. She can see what the Bundle grants now with Get Bundle Repositories, then send an update that includes both changes:

```
GET /v1/organizations/claude_tag/bundles/{bundle_id}/repositories
```